**Q: What does `allow_files_over_limit` mean on the Compliance API's Inference hooks event, and why is it null or missing on some records?**

On the `inference_hooks_config_updated` activity in the Compliance API feed (`GET /v1/compliance/activities`), this optional boolean says whether a file over the size limit is accepted with no file validation, as configured after the change.

It is null or absent in two situations. The first is a save of these settings that left the setting out when the setting is not available to the organization. The second is the record written when the organization's Inference hooks setting was turned on, which sets `enabled` to false; there it is null or absent unless file validation was on. Parse it as nullable rather than reading a missing value as false.